Before a Monday planning call, Priya, who manages operations for an online bookstore, wants a quick picture of last week: which parcels are still moving, what postage cost, and which settings are on the account. She is already working through the agenda with Claude and would rather not stop to dig through another tool.

The EasyPost plugin in the Claude marketplace addresses this. According to its listing, EasyPost brings shipping intelligence into Claude, so users can see where their packages are, what they paid, and how their account is set up without leaving the conversation. The listing describes this as "the fastest way to get a clear read on your shipping operation before you make your next move." Priya connects her EasyPost account and asks those three questions in the chat she already has open.